Which hostnames belong on the list? An engineer at a birdwatching app is about to lock down an agent whose commands fetch sighting data from one server and range maps from another.

The list in question is `egress.fqdnGke.hosts` in the `cma-sandboxes` Helm chart for self-hosted Claude Managed Agents (beta). It applies when `egress.mode` is `fqdnGke`, a mode for Google Kubernetes Engine (GKE) with Dataplane V2 that limits connections to port 443 on the listed hosts. Two kinds of entry are needed:

- Every host that the agents' commands use, here both the sightings server and the map server.
- `api.anthropic.com`, which may be left out only when the sandboxes call the API through a proxy.

Because the mode allows any address that a listed name resolves to, each entry should be a host with trusted DNS.